Nobody on a photo-printing service's team wrote any approval rules for the agent that resizes and sorts customer orders. Before release, the developer wants to know what will happen when it runs a command or calls a remote tool.

In Claude Managed Agents on Amazon Bedrock (beta), a permission policy decides whether a tool call needs approval. A toolset gets a default when its `default_config` sets none. The agent toolset (the built-in tools) and MCP toolsets default to `auto`, where a call can run without your approval, wait for it, or be denied. Where `auto` isn't available, they default to `always_ask`, and each call waits for your approval.

Under either default a call can wait, so the client must handle that. To make every call wait, set `{"type": "always_ask"}` in `default_config.permission_policy` and on each `configs` entry that names another policy.